**An unattended agent run that must stop near $5**

A job left running overnight needs a limit that does not depend on the model's own restraint. Task budgets in the Messages API don't give that guarantee, because they are advisory, counted in tokens, and applied by the model inside one agentic loop. Platform-enforced dollar limits come from Claude Managed Agents (beta), where a session budget caps a single session. The amount is in cents, and the final cost can land a fraction past it. In Python:

```python
session = client.beta.sessions.create(
    agent=agent.id,
    environment_id=environment.id,
    budget={
        "type": "limit",
        "max_list_cost": {"amount": "500", "currency": "USD"},
    },
)
```